A systems administrator sees a laptop's home drive running low on space and needs to know where a claims-screening tool keeps its downloads and reports. The fraud-detection skill in Anthropic's Claude for Healthcare plugin stores all fetched data and all run output under `~/.claude/data/healthcare/fraud-detection/`. Nothing of this kind lands under the plugin install path.

The location matters because the one-time reference download is about 2GB. To move it, the administrator overrides the parent directory with the environment variable `$CLAUDE_HEALTHCARE_DATA`. The skill's quickstart sets the variable this way, keeping an existing value and otherwise using the default:

```bash
export CLAUDE_HEALTHCARE_DATA="${CLAUDE_HEALTHCARE_DATA:-$HOME/.claude/data/healthcare}"
```

Cached data then goes to `$CLAUDE_HEALTHCARE_DATA/fraud-detection/data-cache/`, and run results go to `$CLAUDE_HEALTHCARE_DATA/fraud-detection/out/`.